Anthropic's slow-command reminder for Claude Opus 5.6, delivered as a system message, gains speed from parallel execution. Slow commands get divided into independent parts that run together in one tool call, and scripts written to check or measure something aim for about a minute unless a reliable answer needs more time. No test or check is dropped or run less often, slow ones included. The core instruction reads:

```text
Split slow commands, such as test suites, into parts that don't depend on each other and run them at the same time in one tool call.
```